Searching for "response" in a sheet-music annotation app turns up dozens of lines, and the developer preparing its upgrade from 0.x to 1.x of the `anthropic` Python SDK wants to shorten the list. Several hits consume Claude's HTTP body piece by piece through the `.with_streaming_response` accessor.

Those lines can be crossed off. In 0.x, `.with_streaming_response` already returned `APIResponse` on sync clients and `AsyncAPIResponse` on async clients, and that code runs unchanged on 1.x.

The edits belong to a different accessor, `.with_raw_response`. It used to return `LegacyAPIResponse` and in 1.x adopts the same two classes that `.with_streaming_response` was already using. For values from `.with_raw_response`, `.text` becomes `.text()`, `.content` becomes `.read()`, and on async clients the body reads need `await`.